**What `POST /domains/{domain_id}` keeps and what it overwrites in Claude Tag**

`POST /domains/{domain_id}`, appended to `https://api.anthropic.com/v1/organizations/claude_tag/bundles/{bundle_id}`, updates one allow or block entry in a Claude Tag Bundle. Its body carries `match`, `action`, or the two together. Anything omitted stays as stored, and that includes individual fields nested in `match`. Lists work differently: a list in the request overwrites the stored one, with no merging or appending. The endpoint belongs to the Claude Tag API, which is in beta and open only to Claude Enterprise organizations.